An independent developer who runs a small Model Context Protocol (MCP) server is tired of its tool list overwhelming the model. She would like to listen in on the people working on this problem but expects to need an invitation or a company affiliation.

She needs neither. Meetings of the MCP Progressive Disclosure Working Group, the group exploring how to organize tools, resources, prompts and tasks beyond flat lists, are open to anyone. They are published at meet.modelcontextprotocol.io under the tag `progressive-disclosure-wg`, at this address:

```
https://meet.modelcontextprotocol.io/tag/progressive-disclosure-wg
```

For conversation between calls, she can join the `#progressive-disclosure-wg` channel on the MCP Contributors Discord.